# Worked Example: A Staging Deployment Step with the Claude Code Base Action

This step uses `anthropics/claude-code-base-action`, the GitHub Action that runs Claude Code in a workflow, to hand Claude Code a deployment task together with environment values:

```yaml
- name: Deploy with custom environment
  uses: anthropics/claude-code-base-action@beta
  with:
    prompt: "Deploy the application to the staging environment"
    settings: |
      {
        "env": {
          "ENVIRONMENT": "staging",
          "API_BASE_URL": "https://api-staging.example.com",
          "DATABASE_URL": "${{ secrets.STAGING_DB_URL }}",
          "DEBUG": "true",
          "LOG_LEVEL": "debug"
        }
      }
    claude_args: '--allowedTools "Bash(git:*),Read,Glob,Grep"'
    anthropic_api_key: ${{ secrets.ANTHROPIC_API_KEY }}
```

**The task.** The instruction is written inline through `prompt`. It could instead live in a file whose path is given in `prompt_file`. Exactly one of those two inputs must be present; supplying both is not allowed.

**The settings.** Here `settings` holds Claude Code settings as an inline JSON string. The same input also accepts a path to a settings JSON file.

**The environment.** Everything in the `env` object of `settings` is available during the Claude Code session. Values may reference GitHub secrets, which is how `DATABASE_URL` gets its value from `${{ secrets.STAGING_DB_URL }}`.

**The CLI arguments.** `claude_args` passes extra arguments straight to the Claude CLI, in this case an `--allowedTools` list.

**What is left unset.** The step does not set `show_full_output`, so it keeps its default of `'false'`. That input shows the full JSON output and may expose secrets. It also switches on automatically whenever GitHub Actions debug mode is active, so a debug run of this step would show the full output even though the YAML never mentions the input.